# Running a command with a lot of text in Claude Code on Windows

A very long command can be refused when Claude Code runs on Windows. The way around the refusal is to move the bulk out of the command line: have Claude save the long text to a file and issue a short command instead. You can recognize this case by either `on Windows, one this long runs only if it can be checked whole` or `it is too long to hand to PowerShell on Windows`.